**`async with AgentToolContext(...)` in Python**

`AgentToolContext` works as an async context manager in the Python SDK for self-hosted Claude Managed Agents workers (beta). Give it a working directory, your SDK client and the session ID from the claimed work item, then build the toolset inside the block. With `workdir="/workspace"`, skills download to `/workspace/skills/<name>/`.

```python
from anthropic.lib.tools.agent_toolset import (
    AgentToolContext,
    beta_agent_toolset_20260401,
)

async with AgentToolContext(
    workdir="/workspace", client=client, session_id=work.data.id
) as env:
    tools = beta_agent_toolset_20260401(env)
```